**`@v1` or v1.0.298: the workflow versions for auto mode**

Version v1.0.298 is the earliest numbered release that Anthropic accepts for workflows that need auto mode beyond February 16, 2027; anything later also works, and so does `@v1`. The deadline exists because server-side safety checks will be required for Claude's auto mode from that day, with client-side checks no longer functioning. These version options, published by Anthropic on December 18, 2026, apply to GitHub Actions.